**Lab: measuring whether a deferred tool can be found**

*Goal:* check a tool's discoverability under the Claude API's regex tool search tool (`tool_search_tool_regex_20251119`) using plain Python. A deferred tool (`defer_loading: true`) loads only when a search finds it.

*Step 1. Collect the searched text.* The search covers a tool's name, description, argument names and argument descriptions.

```python
import re

tool = {
    "name": "get_forecast",
    "description": "Five-day outlook for a city",
    "input_schema": {"type": "object",
                     "properties": {"location": {"type": "string"}}},
    "defer_loading": True,
}
fields = [tool["name"], tool["description"]]
for arg, spec in tool["input_schema"]["properties"].items():
    fields += [arg, spec.get("description", "")]

print(any(re.search(r".*weather.*", f, re.IGNORECASE) for f in fields))
```

*Step 2. Read the result.* The script prints `False`, because no field contains "weather". The pattern is realistic: Claude, on supported models such as `claude-fable-5-1`, writes broad patterns of this kind and not exact matches. Changing letter case wouldn't help, as matching is case-insensitive. If nothing else in the catalog matched, the API would raise no error. It would return a `tool_search_tool_search_result` with `tool_references` empty.

*Step 3. Add a keyword.* Change the description to "Five-day weather outlook for a city" and rerun. The output becomes `True`. Common keywords in descriptions make tools easier to discover.

*Step 4 (optional). Surface the tool from your own search.* If you supply a custom client-side search tool, answer Claude's call to it with a standard `tool_result` holding `tool_reference` blocks, which name the tools found:

```json
{
  "type": "tool_result",
  "tool_use_id": "toolu_your_tool_id",
  "content": [{ "type": "tool_reference", "tool_name": "get_forecast" }]
}
```

`get_forecast` must also be defined in the request's top-level `tools` parameter, normally still with `defer_loading: true`.